**Help desk playbook: four tickets about attachments on claude.ai**

This playbook is for Claude Enterprise organizations that use file checks, the beta Inference hooks feature in which an AI security server allows or denies member uploads. The request sent to that server is a file frame.

**"My message won't send after an attachment error."**
A refused file isn't sent, and the member might need to remove it before the typed text can go out.

**"I got a vague error, but my colleague got an explanation."**
The usual text after a deny is the server's `deny_reason`, then the organization's custom blocked prompt message. A general error, or no text at all, can appear on some screens and in older versions of the apps.

**"I never sent the message. Why did security see my file's details?"**
The details go to the server when the file is attached, not when the message is sent. Members should be told this in advance.

**"My large file was refused, yet the server has no record of it."**
A covered file above the organization's size limit produces no file frame, and Anthropic refuses it by default. If a similar file went through for someone else, look for shadow mode, an upload outside the rollout percentage, or **Allow with no check**. Anthropic doesn't refuse oversized files in those cases, and the server doesn't check them.

**Escalate: a denied code file whose text Claude still received.**
The app can read a plain text or code file itself and send the text with the message, as it usually does in the unified Claude experience. Denying an uploaded copy might not stop that text. Like pasted text and voice text, it gets no file check and can be stored before the server answers. Confirm that **Check prompts and tool calls** is on: only a prompt check can see such text, and possibly only part or none of a long one.